**Q: I'm on Claude Pro and was told to turn on "Code execution and file creation" to use skills, but I can't find anything with that name. Am I looking in the wrong place?**

You may be seeing the updated Settings layout, where that setting is called Create and edit files. On individual Free, Pro, Max, and Ultra plans, go to Settings > Capabilities and make sure it is enabled under whichever name you see. Skills, which give Claude specialized knowledge and workflows, need it to run.

With that on, toggle individual skills on or off as you need them. From your skills list you can enable the example skills and also upload skills of your own.